Halfway through the afternoon, Tomás, a game developer, notices that his Claude Code add-ons have stopped doing anything. His studio's audit plugin no longer writes lines to the debug log either. He waits a while, hoping everything comes back by itself.

One explanation fits what he sees. Mods are plugins that run code inside Claude Code, and a worker thread runs the installed ones. After that thread crashes three times, Claude Code can unload all mods that aren't built in, both a user's and the organization's. Waiting doesn't restore them, because they stay off until the user takes one of two steps. Tomás can run this command in the current session:

```
/reload-plugins
```

His other choice is to start a new Claude Code session.